An agent built on the Claude SDK tool runner doesn't need hand-written code to summarize its conversation and swap in the result. The runner can send the on-demand compaction request (beta) and replace its own history with the returned message, once the turn in progress and that turn's tool calls have finished. You must supply the `compact-2026-09-04` beta at runner creation, since it isn't added automatically. The trigger is one runner method: `compact_before_next_turn()` in Python, `compact_before_next_turn` in Ruby, `CompactBeforeNextTurn()` in Go and C#, and `compactBeforeNextTurn()` in PHP, Java and TypeScript.